Does a self-hosted worker reach less after you add a second or third workspace to its Google Cloud project? On Claude Models on Google Cloud (Anthropic managed), where Claude Managed Agents is in beta, the answer is no. Each added workspace falls under the same project-wide IAM role that the worker already has, so nothing gets narrower. Separate workspaces are the wrong tool for limiting the worker there, and keeping untrusted workloads apart takes a different Google Cloud project for each one.